**Testing a backup of self-hosted Claude Managed Agents on Kubernetes**

A database backup of self-hosted Claude Managed Agents can be checked without downtime. The test loads the backup into a second database, named `<database>_restored`, and deletes that database afterward. The live deployment runs throughout, and an error-free load counts as a pass.

The procedure starts from the connection string, which supplies the values of `<database>` and `<role>`. It is found under `migrate.database.url` in the server values file, and `database.url` is the fallback when the first setting is absent. Two adjustments apply: the password is omitted, since the load command prompts for it, and any certificate path must point at a copy on the machine that runs the test.

A database administrator connected to the `postgres` database creates the target:

```sql
CREATE DATABASE <database>_restored OWNER <role>;
```

The backup is encrypted, so the `age` tool (version 1.4.0 or later) decrypts it with the backup key and pipes it to `pg_restore`. The two file names stand for the paths of the real backup key and backup.

```bash
age -d -i cma-backup.agekey cma_server-<old-version>.dump.age \
 | PGSSLMODE=require pg_restore -d '<connection-string-for-restored-database>' --no-owner --exit-on-error
```

The major version of `pg_restore` has to match that of the database server, and the database in the connection string has to be changed to `<database>_restored`.

After an error, the operator fixes the cause, drops the second database, and repeats both the create step and the load step. The same statement, run by the administrator, ends a finished test:

```sql
DROP DATABASE <database>_restored;
```